A user who knows which behavior to prevent can state it as an instruction, as in `/hookify Don't use console.log in production files`, and the request is analyzed and turned into a rule file. Someone who prefers to write the file directly can create `.claude/hookify.my-rule.local.md` manually. To have the recent conversation analyzed for behaviors worth preventing, the command is run bare:

```
/hookify
```

These are the three routes to a rule in the hookify plugin.